**Model-backed reviews and authentication**

Model-backed reviews are the parts of the Claude Code security-guidance plugin that make a model call: the end-of-turn diff review and the commit review. They depend on the session having a route to a model, either through Anthropic authentication or through a configured third-party provider such as Amazon Bedrock or Google Cloud's Agent Platform. If the session has neither, the plugin skips both reviews. The per-edit pattern check makes no model call and is the only layer that runs in that case.